When Zoom webhook events show up twice, suspect a handler without idempotency or delayed responses. When requests fail with a 401 invalid signature, look for a mismatch in the raw body or in the secret. When nothing arrives at all, the endpoint may be unreachable or the subscription wrong. These three diagnoses make up the Fast Decision Tree, step 7 of the Webhooks 5-Minute Preflight Runbook in the partner-built Zoom plugin of Anthropic's knowledge-work-plugins repository.